Tomasz, a trade journalist, is writing a feature on why bank and insurance leaders keep raising artificial intelligence in interviews. His editor wants to know how an AI developer explains the trend, with the claim properly attributed.

Anthropic's guide "Claude for the financial industry", published on claude.com, states a position he can cite. It opens with the sentence "AI is rapidly transforming financial services." It then names three pressures that executives face: margins, talent and regulation. According to the guide, executives under those pressures are embracing AI technology for faster, better answers.

In his article, Tomasz presents this as Anthropic's view and names the guide. He quotes the second sentence in full: "As executives face pressures on margins, talent, and regulation, they are embracing AI technology for faster, better answers."